On her first day as a product manager, Amara gets a new laptop and finds none of the team's plugins. The banner on the **Plugins** page says "host git credential helper returned no credential". She has an account on the company's git server but has never signed in to it from this machine.

Her company distributes plugins to Claude Desktop on 3P through a git plugin marketplace, a repository holding a `marketplace.json` catalog. Its entry uses `"userGit"`, which means Claude Desktop sends the credential from each user's own git credential helper. Amara's helper returned nothing for the repository's host.

She fixes it in her own terminal:

```
git ls-remote <repository URL>
```

She completes the sign-in, so that her credential helper stores the credential. Then she clicks **Retry** in the banner, and the plugins appear without an app restart.